# Troubleshooting: MCP servers and tools that stop working in a managed Claude Desktop

Administrators control MCP (Model Context Protocol) servers in Claude Desktop through managed configuration keys. Four symptoms trace back to October 2026 releases.

**A plugin's local MCP server no longer starts.** Check whether `isLocalDevMcpEnabled` is `false`. Claude Desktop v3.1623.0 (2026-10-20) widened that value so that it also stopped local servers from plugins, including the organization's own marketplaces. The org-plugins directory was exempt. It also stopped servers from Claude Code's `managed-mcp.json` that use `${VAR}`, and, in Code, servers from Claude Code's own configuration files.

**One `managed-mcp.json` server runs and another doesn't.** Look at where the variable sits. v3.1623.4 (2026-10-22) changed both `isLocalDevMcpEnabled` set to `false` and `allowedPluginMcpServers`: a local server that uses `${VAR}` only in its `env` values ran again. A server with a variable in its command or arguments was still stopped.

**A managed server is present, but a tool is blocked.** Read the entry's `toolPolicy` in `managedMcpServers`. From v2.37337.1 (2026-10-13), any value other than `allow`, `ask` or `blocked` blocked that tool. If `toolPolicy` was not a map of tool names, every tool was blocked. The entry stayed in place with a configuration error, where it used to be dropped, so a visible server doesn't prove that its policy is valid.

**Code sessions handle MCP approvals differently after an update.** Check `mcpPersistentAlwaysAllowEnabled`. In v2.42304.0 (2026-10-15), setting it to `false` began to apply to Code sessions as well, whether they run on the device, in WSL or over SSH.

Note the installed Claude Desktop version first, because each behavior starts with the release named above.